Ten minutes is how long the beta Anthropic Rust SDK lets a Claude API request run before it times out, unless you choose another value. An application that wants one particular message call to give up after 20 seconds can set that limit on the call itself with `timeout()`:

```rust
let message = client
    .messages()
    .create(params)
    .timeout(Duration::from_secs(20))
    .await?;
```

If a shorter limit should apply everywhere, put the same method on the builder instead, as in `ClientBuilder::from_env().timeout(Duration::from_mins(1)).build()?`, which makes one minute the default for all of that client's requests.